The `breakdown-diagnosis` skill, part of Anthropic's Claude for Manufacturing plugin, is written for the moment a machine goes down. It reads the sensor window before the failure and the asset's maintenance history, including the free-text close-out notes that technicians wrote on past jobs. It also reads photos of what the technician can see and the manufacturer's troubleshooting tree. From that evidence it ranks the likely causes. What it produces is always a draft, which the technician applies.